**Q: So I was sitting at an empty prompt in Claude Code, tapped the left arrow, and suddenly my conversation was replaced by a different screen. What did I just do?**

You triggered a keyboard shortcut. In a Claude Code session that you started in the terminal, pressing `←` while the prompt is empty backgrounds the session and opens agent view.

The shortcut is governed by `leftArrowOpensAgents`, a Boolean global config key stored in `~/.claude.json`. Its default is `true`, which is why it worked without any setup on your part. When agent view is available, `/config` lists the setting as **← opens agents**, and setting the key to `false` turns the shortcut off. Placing the key in `settings.json` has no effect, since Claude Code ignores it there.